The `cma-server sched` command is how you clean up dynamic workflow runs after a database restore of self-hosted Claude Managed Agents. With no server running, it can list runs and end them. This matters because the server resumes each run that was open when the backup was taken, and a resumed run can perform its actions again. End every run that must not continue before any server starts. The new release's archive includes documentation with the exact usage. Backups taken on a release earlier than 0.20.0 don't need this step.